**Worked example: counting Salesforce accounts by industry**

Suppose an analyst wants account counts per industry for a recent period. The rules applied below come from the Salesforce REST API reference in the salesforce plugin of Anthropic's claude-tag-plugins repository.

The work starts with a grouped statement in SOQL, Salesforce's query language. `<dateField>` is a placeholder for whichever date field matters.

```
SELECT Industry, COUNT(Id)
FROM Account
WHERE <dateField> = LAST_QUARTER
GROUP BY Industry
```

`LAST_QUARTER` is a relative date literal. Others that could take its place include `TODAY`, `YESTERDAY`, `THIS_MONTH` and `THIS_FISCAL_YEAR`, along with the forms that take a number: `LAST_N_DAYS:n`, `NEXT_N_DAYS:n`, `N_DAYS_AGO:n` and `LAST_N_FISCAL_QUARTERS:n`. A fixed boundary is written without quotes, as `YYYY-MM-DD` for a date or `YYYY-MM-DDThh:mm:ssZ` for a datetime.

The statement is sent in the `q` parameter of `GET /query`, and the response has this shape:

```
{totalSize, done, records[], nextRecordsUrl?}
```

Because the query uses `GROUP BY`, its records are `AggregateResult` records. The count has no alias in `SELECT`, so it arrives as `expr0`. The other aggregates on offer are `COUNT()`, `COUNT_DISTINCT(field)`, `SUM()`, `AVG()`, `MIN()` and `MAX()`, and `GROUP BY ROLLUP(...)` or `CUBE(...)` would add subtotals.

For work on parts of a date, SOQL has `CALENDAR_YEAR()`, `CALENDAR_QUARTER()`, `CALENDAR_MONTH()`, `FISCAL_YEAR()`, `FISCAL_QUARTER()`, `DAY_IN_WEEK()`, `DAY_ONLY()` and `HOUR_IN_DAY()`. It also provides `CONVERTTIMEZONE()`, `FORMAT()`, `convertCurrency()` and `toLabel()`, which returns a picklist label instead of the API value.

If the analyst then queries the underlying records, the response may include `nextRecordsUrl`. That value is a full path and can be requested verbatim, or the next page can be fetched with `GET /query/{queryLocator}`. The header `Sforce-Query-Options: batchSize=N`, with N from 200 to 2000, adjusts the page size.